A product designer with a feature idea and no coding skills wonders whether large companies expect people like him to build anything themselves. Spotify did, according to Niklas Gustavsson, its Chief Architect and VP of Engineering. In an Office Hours interview with Boris Cherny, creator of Claude Code, he said Spotify was making a big investment in prototyping, meaning building working versions of ideas to try out and share. The investment was aimed at engineers and also at what he called "the non-engineering cohort." His reason was that Claude and similar tools had unlocked a new route: they "allow anyone to take their idea, whatever that idea is, express that in natural language and have Claude go implement that." On that account, the designer's part is to describe the idea in ordinary words and have Claude implement it.